**Updating a Claude conversation without a 400 error**

An application that needs to give Claude new instructions, tools, or context mid-conversation should only append. The update goes at the end of the conversation and stays there afterward, and nothing sent earlier is edited. Rewriting the system prompt, the tool list, or a past message can invalidate the thinking that follows it on Claude Haiku 5.5, Sonnet 5.5 and 5.6, Opus 5.5 and 5.6, Mythos 5.1 and 5.2, and Fable 5.1 and 5.2. These are the models with preserved thinking, and the test such a request fails, possibly with a 400 error, is called the prefix check.